A newly added Claude Tag connector, such as the one for Asana, reaches threads in two different ways. New threads in a channel where the connector is on pick it up on their own. In a thread that already existed, someone has to ask Claude to use the service by name, for example by telling @Claude to use Asana.